Volunteers and organizers at a film festival share a programming assistant, where they upload stills and press kits for an agent to summarize. The developer building the file browser has started sketching a lookup table of who sees what, then asks whether the server already draws such lines.

On a self-hosted Claude Managed Agents server, access to files in the Files API (in preview there) depends on a person's role. Administrators reach every file. People with the `developer` or `user` role are restricted to their own uploads and the files of sessions that they can read. A volunteer with the `user` role therefore sees a narrower set than a festival director who is an administrator.

The server API key also reaches every file. An operator who uses their own authorization service must give it rules for the `file:` actions, such as `file:get` and `file:attach`.